A subtitling studio is writing alert rules for the service through which Claude reaches its glossary server. The first draft fires on any log line containing "disconnected".

That rule would fire on normal behavior. The tunnel client of a Claude Enterprise MCP tunnel calls Anthropic's tunnel endpoints `relay`, and Anthropic can close a connection at any time, such as during its own deployments. The client then logs `relay disconnected, reconnecting` and reconnects by itself, while new requests use another open connection.

Better alerts use the three conditions that signal trouble:

- The `attempt` value keeps rising.
- All connections stay down for more than 1 minute.
- A pod stops being Ready.

If one of them holds, treat it as a tunnel client that never connects: run its `doctor` command and fix the check that fails.